**`iat`, `nbf` and `exp` in a Claude Tag identity token**

These three claims set the validity window of the signed JWT that Claude Tag presents through Federated agent access. Each is a count of seconds since the Unix epoch. An example payload has:

```json
{
  "iat": 1756600000,
  "nbf": 1756599985,
  "exp": 1756600600
}
```

`iat` is the issue time. `nbf`, the not-before time, falls 15 seconds earlier, which is current behavior and may change. `exp`, the expiry, comes 600 seconds (10 minutes) after `iat`.